Easy cases pull an average upward and can bury a rare but serious event. That is a problem when a Claude API agent is being evaluated for data deletion or irreversible actions, though averaging is correct when the goal is to learn typical-case quality. For the rare high-stakes question, the eval should combine its scores by fail-on-any or worst-case aggregation.